**Q: `amount` vs `list_amount` in the Claude Enterprise user cost report: what's the difference, and are these dollars?**

They are not dollars. Both fields are strings in fractional cents, so a value of `"1250.5"` means $12.505. In each row returned by the legacy endpoint `GET /v1/organizations/analytics/user_cost_report`, `amount` is the cost after discounts but before credits, while `list_amount` is the list-price cost before discounts. The `currency` field gives the currency code and is currently always `"USD"`.

Parse the strings as numbers and divide by 100 to display dollars. The endpoint is available to organizations on a Claude Enterprise plan and requires an API key with the `read:analytics` scope; for new integrations, Anthropic points to `GET /v1/organizations/analytics/cost`.